**Q: Is there a Claude Code command that compares results with my plugin versus without it? I assumed `claude plugin validate` did that.**

The command you want is `claude plugin eval`. In Claude Code, it compares output with the plugin against what Claude produces without it, and it does so for the whole plugin. That makes it useful for testing behavior before you submit to the Claude plugin directory, whose validation and scan look only at how a plugin is built.

`claude plugin validate` has a different purpose. It only checks that your files are well-formed, catching syntax and schema errors:

```bash
claude plugin validate ./your-plugin
```

Passing that command doesn't show whether the plugin improves output. Use `claude plugin eval` for the comparison, and also load the plugin on each surface your users will use.